The owner of a craft brewery registered its name in the United States nearly five years ago and asks his lawyer whether anything needs doing. According to the portfolio skill in Anthropic's claude-for-legal ip-legal plugin, a US trademark needs a §8 Declaration of Use between the 5th and 6th anniversary of registration; for Madrid designations the filing is §71. A combined §8/§9 renewal follows at 10 years and every 10 years thereafter. §8 and §9 filings have a 6-month grace period with a surcharge, but there is no grace for the underlying use itself. §15 Incontestability becomes available after 5 years of continuous use. The skill says these rules reflect public requirements as of its build date, so the lawyer should confirm the dates in USPTO TSDR before filing.